How hard should each request work when a Claude API agent fans tasks out to parallel subagents for a whole session? Anthropic's Python orchestration mode example answers with an ordinary documented setting. Effort goes at the top level of every request, so no beta header is involved, and nothing higher is concealed beyond the published levels. The value that the example picks for `claude-opus-5-6` is `xhigh`.